**Skill use on a day without a session**

A skill or plugin used in a chat is reported under `sessions` even when no session took place that day. Tool actions and file edits follow a different pattern: they go to `sessions` while a session is under way, which can push `action_count` and `file_edit_count` in either direction. Counts of artifacts can shift from `chat` to `sessions` or the reverse. These placements apply to the `chat_cowork_unified_metrics` objects in List User Activity, part of the Claude Enterprise Analytics API, for Chat and Cowork unified chats on the November 20, 2026 session rule.